The smallest valid agent in the Claude Managed Agents beta says what it is called and which Claude model powers it. System prompt, tools, MCP servers, skills and the remaining fields can all be left out. The two required values go in `name` and `model`. For the second, a plain ID like `"claude-opus-5-6"` works, and so does an object that adds options, for example `{"id": "claude-opus-5-6", "speed": "standard", "effort": "high", "inference_geo": "global"}`.